ListAgents, CreateAgent, GetAgent, UpdateAgent, ArchiveAgent and ListAgentVersions make up the full set of agent operations in the Claude Managed Agents beta, where an agent is a saved configuration that sessions reference.

```
GET  /v1/agents                        ListAgents
POST /v1/agents                        CreateAgent
GET  /v1/agents/{agent_id}             GetAgent
POST /v1/agents/{agent_id}             UpdateAgent
POST /v1/agents/{agent_id}/archive     ArchiveAgent
GET  /v1/agents/{agent_id}/versions    ListAgentVersions
```

None of the six uses the `DELETE` method: agents cannot be deleted, only archived, and archiving is permanent. Updates go through `POST`. Every request carries the header `anthropic-beta: managed-agents-2026-04-01`.